The CourtListener plugin for Claude has four alert tools, arranged in two pairs. For search alerts there are `create_search_alert` and `delete_search_alert`. For docket alerts there are `subscribe_to_docket_alert` and `unsubscribe_from_docket_alert`. The plugin's Claude marketplace listing says that users can set up alerts for new opinions or docket updates on the Free Law Project's legal research platform.